**Q: Thousands of people use our Claude API chatbot with what is basically one system prompt, yet it looks like each of them pays for a separate cache write. Here's the Python:**

```python
system = f"Session {session_id}. " + BASE
if beta_flag:
    system += BETA_RULES
```

Both lines split your prompt cache, which only matches on an identical prefix. The f-string puts a session ID into the system prompt, so every session gets its own prefix and no two users share an entry. A user ID would have the same effect.

The conditional is a second problem. Each `if flag: system += ...` branch produces different system text, so every combination of flags is a distinct prefix with its own cache entry. Keep `system` frozen at `BASE`, and send the session details and flag-dependent instructions later, in `messages`.